**`memory_20250818`**

`memory_20250818` is the tool type that enables the memory tool, Claude's persistent file directory, in a Claude API request. The `tools` entry holds only a `type` and a `name`, and the `name` must be `memory`. Because Anthropic provides the tool, you write no input schema for it. This Python SDK request is fully configured:

```python
import anthropic

client = anthropic.Anthropic()

message = client.messages.create(
    model="claude-opus-5-6",
    max_tokens=2048,
    messages=[
        {
            "role": "user",
            "content": "Help me respond to this customer service ticket.",
        }
    ],
    tools=[{"type": "memory_20250818", "name": "memory"}],
)

print(message)
```